Devon has a staging MCP server at a URL that isn't saved in any catalog, and he needs to talk to it using the newer protocol generation. With no catalog entry, there is no saved setting to edit.

The experimental `mcpdo` client, which ships in `@modelcontextprotocol/inspector`, negotiates the same protocol eras as the other MCP Inspector clients. Its `connect` command takes `--era` with the value `legacy`, `auto` or `modern`. For an ad-hoc target, meaning a URL or command given directly in place of a catalog entry name, this flag is the only way to set the era. For a catalog entry, it overrides the entry's `protocolEra`.

```bash
mcpdo connect https://example.com/mcp --era modern
mcpdo connect my-server --era legacy
```

Afterwards, `mcpdo connections/list` tags each connection `[legacy]` or `[modern]`, so Devon can confirm the result.